A podcast-editing service runs its back end on Kubernetes. The engineers want creators to log in with Claude accounts, and they would prefer to use the tokens their infrastructure issues over storing a fixed secret.

Signing in with Claude (beta) supports this through a client assertion: a short-lived JWT that an identity provider issues to your back end. The back end sends it to prove that a request to `auth.claude.com` comes from the app. Providers include AWS, Google Cloud, and Kubernetes, so this team's cluster can be the issuer. The method is for confidential clients, the type for apps with a back end.

Should the service use a different provider, another OpenID Connect (OIDC) provider works as a federation issuer, provided that it lets you set the JWT's audience.